One dictionary per request, gathered into a Python list, is the input for batch PDF processing with Claude's Message Batches API. In this sketch `encoded_pdfs` maps a label to a base64-encoded PDF string. The finished list is passed as `requests` to `client.messages.batches.create`, where `client` is an `anthropic.Anthropic()` instance from the Python SDK.

```python
import anthropic

entries = [
    {
        "custom_id": label,
        "params": {
            "model": "claude-opus-5-6",
            "max_tokens": 1024,
            "messages": [
                {
                    "role": "user",
                    "content": [
                        {
                            "type": "document",
                            "source": {
                                "type": "base64",
                                "media_type": "application/pdf",
                                "data": data,
                            },
                        },
                        {"type": "text", "text": "List the tables in this file."},
                    ],
                }
            ],
        },
    }
    for label, data in encoded_pdfs.items()
]

client = anthropic.Anthropic()
message_batch = client.messages.batches.create(requests=entries)
```